**Custom tools in the Claude Agent SDK**

Custom tools are functions that you write and that Claude can call during a conversation in an application built on the Claude Agent SDK. They are delivered through the SDK's in-process MCP (Model Context Protocol) server, which is available in both Python and TypeScript. Through a custom tool, Claude can reach a database, call an external API, run domain-specific logic, or use any other capability that your application needs.